**What each `None` does in one `agents.update` example**

`client.beta.agents.update` in the Python SDK interprets `None` according to where it appears in a Claude Managed Agents (beta) agent's configuration:

```python
cleared_agent = client.beta.agents.update(
    agent.id,
    description=None,
    metadata={"team": None},
    multiagent={"type": "multiagent_20261001", "workflows": None},
)
```

On `description` it clears the text. On the `team` key it deletes that key from `metadata`. On `workflows`, a setting of the `multiagent` block for handing work to other agents, it restores the default, and that default turns dynamic workflows on.